Only the budget is excepted from a strict rule about stops on one type of thread in Claude Managed Agents (beta) sessions with async tools. Every other stop makes the thread fail, brings its scripts to an end and closes whatever calls are open, including those the developer hasn't answered yet. The type of thread is a workflow run's thread, which also follows the rules for a subagent's thread.